**I'm new to Facebook Ads by Markifact and honestly not sure where to begin. Is there anything in the plugin that walks me through it?**

The plugin includes a component called `getting-started` for exactly that situation. Its Claude marketplace description says to use it "for onboarding or guidance on the plugin's workflow." It teaches how to use the Markifact plugin to discover and run marketing operations, how to select connections and accounts, and how to work with files. The hands-on Facebook Ads tasks, such as reports and account audits, belong to the plugin's other component, `facebook-ads`, while `getting-started` is the one for learning how Facebook Ads by Markifact works.